**Q: A friend told me Matt Pocock's Skills is basically a faster way to vibe code. Is that a fair description?**

No. The Matt Pocock's Skills plugin in the Claude marketplace positions itself as the alternative to vibe coding, and its listing says the skills enforce structured practices. Five are named. Grilling sessions put your thinking under stress before any code gets written. Test-driven development runs in red-green-refactor loops. Code review is dual-axis, meaning it covers both standards and compliance with the spec. Domain modeling builds a vocabulary that is shared. Finally, spec and ticket generation takes conversations and converts them into work items that can be acted on.